Habit tells a developer at a toy maker to remove a broken deployment and reinstall it whenever something fails. This time the failure hit the connection between Claude and the product-catalog tools.

For a Claude Enterprise MCP tunnel on Helm, uninstalling is right in only one case, and the release history reveals it:

```bash
helm history mcp-tunnel -n mcp-tunnel
```

If the output shows only a failed revision 1, the first install failed. The developer runs the following, which keeps the `mcp-tunnel` Secret, and then installs the chart again:

```bash
helm uninstall mcp-tunnel -n mcp-tunnel
```

If an upgrade failed instead, the release stays installed and the developer repeats the same `helm upgrade`. The Secret must survive in both cases, since it can hold a certificate authority already on the tunnel. Substitute another install name where one is used; research preview tunnels need release 3.0.0 or later.